Sisense MCP runs every request as the signed-in Sisense user, so existing permissions and data security apply unchanged when that person works through Claude. The connector never creates, edits or deletes dashboards, widgets, models or data in Sisense. One action does reach outside the chat: a Pulse run on demand sends its notifications if it fires.